**Where raw-schema structured outputs are stable**

Raw-schema structured outputs let a request carry a plain JSON schema that Claude's response must follow. The feature's status is stable on each of these platforms:

- Claude API
- Amazon Bedrock
- Amazon Bedrock (bedrock-runtime)
- Claude Platform on AWS
- Claude Models on Google Cloud (Anthropic managed)
- Claude Models on Google Cloud (Google managed)
- Microsoft Foundry